A research assistant for a science magazine gets a 400 error with the code `thread_unsupported_request` on a follow-up question. The request visibly holds only three cache marks, a top-level one and two on new message blocks, so the developer is puzzled.

The assistant uses message threads (beta header `message-threads-2026-08-12` on the Claude Messages API), where a create request stores the conversation and continue requests add to it. Any request with `thread` is limited to 4 `cache_control` breakpoints. The top-level `cache_control` takes one slot. Breakpoints on the create request's `system` and `tools` are counted again on each continue request, even though those fields aren't resent. Breakpoints on earlier stored messages are not counted.

His create request had one breakpoint on `system` and one on `tools`. Adding the three visible ones makes five, and one too many triggers the error. Dropping one of the two message breakpoints brings the request to 4.